`AnthropicVertex`, the client class of Anthropic's TypeScript/JavaScript package `@anthropic-ai/vertex-sdk` for the Claude API on Google Vertex AI, uses the default Google Cloud authentication flow automatically. Its constructor accepts `region` and `projectId` options for setting the region and the project in code:

```js
import { AnthropicVertex } from '@anthropic-ai/vertex-sdk';

const client = new AnthropicVertex({
  region: 'global',
  projectId: 'my-project-id',
});
```